**Q: A colleague told me Windsor.ai for Social Media can post carousels and stories to Instagram, not just single photos. True?**

Your colleague is right. On Instagram, the Windsor.ai for Social Media connector from the Claude marketplace publishes four kinds of post: image, Reel, carousel and story. It also manages comments, with four actions available: replying to a comment, hiding it, unhiding it and deleting it. Media that has already been published can be deleted as well. The connector's listing says that Claude asks you to confirm each change before it runs, which applies to these Instagram actions.